After a redeploy wiped its temporary disk, a ferry operator's timetable assistant lost the identifier of its Claude configuration, and someone pasted it back from a chat thread. The developer wants a durable home for that value.

Claude Managed Agents (beta) expects the agent, a persisted config, to be created once, with its ID reused by every session. There are two ways to keep the ID across runs:

- **`ant apply`:** define the agent as a version-controlled file and sync it with this `ant` CLI command, which records the ID in `claude-lock.json`. From then on the agent is changed through its file, since an outside update makes the next `ant apply` refuse to run.
- **A guarded setup script:** call `agents.create()` only when no ID exists, and save the returned ID to a config file, an environment variable or a secrets manager.

Either way, each run loads the ID and calls `sessions.create()`.